Overnight, the certificate on a used-camera retailer's connection to Claude gained a later end date. Nobody logged in, nothing restarted, and the developer wants to know who changed it.

Nobody had to. In a Claude Enterprise MCP tunnel on the setup token or your own CA option, a renewal runs daily. When the server certificate has 30 days or less left, the renewal signs a new one with that install's certificate authority (CA). No token is involved, no API call is made, and the install's proxy carries on without a restart.

Two follow-ups remain. The retailer's other installs of the tunnel stack each need their own check. The CA also needs a look, because renewal doesn't check the CA's expiry date. That date is on the tunnel's page in claude.ai. An install that uses your own server certificate, as every `kubectl apply` install does, must be renewed by you.